**Q: Dashboards often get built and then ignored. Was Jamf's Claude-built department scorecard just something leaders looked at without acting on it?**

No. Anthropic's case study on Jamf credits the scorecard, an interactive HTML dashboard that Jamf's AI program team built with Claude, with three specific decisions. It identified a department that had low access despite strong training completion. It surfaced a training gap, and that finding led to a gamification initiative. It also helped Jamf redistribute licenses to the employees who needed them. The scorecard draws on data from Okta, Jamf's learning management system, usage reports, and Jira, and all 16 department leaders were reviewing it weekly when the case study was written.